Support teams triage tickets, answer complex inquiries on demand and follow workflows that take several steps. Anthropic states that Claude can handle each of these, drawing on rich context awareness for the complex inquiries, and that its responses are conversational and warm in tone. The claim, which names no particular model version, appears under the customer support use case for Claude in Microsoft Foundry.